**`mcp-publisher login github`**

`mcp-publisher login github` starts the OAuth flow for GitHub authentication to the official Model Context Protocol (MCP) Registry, which is currently in preview. Run it from the server project directory:

```bash
mcp-publisher login github
```

The `mcp-publisher` CLI tool prints a code, such as `ABCD-1234`, and waits for authorization. Open https://github.com/login/device, enter that code and authorize the application. The terminal then reports "Successfully logged in". This interactive flow currently grants only the personal namespace, not an organization namespace.